The TRES Finance plugin for Claude Code is laid out in three main parts. A `skills/` folder contains 20 skills, each in its own subfolder. A `.mcp.json` file holds the TRES Finance MCP (Model Context Protocol) connector. The `.claude-plugin/` folder contains two files: `plugin.json`, with the plugin metadata and userConfig, and `marketplace.json`, with the marketplace listing.

```
tres-finance-plugin/
├── .claude-plugin/
│   ├── plugin.json        # Plugin metadata & userConfig
│   └── marketplace.json   # Marketplace listing
├── skills/
├── .mcp.json              # TRES Finance MCP connector
├── CHANGELOG.md
├── LICENSE
└── README.md
```